Two engineers at a logistics firm disagree in a planning meeting. One wants every Zoom task handled by fixed code that behaves the same way each time, and the other wants an AI assistant to pick its own tools. The "APIs vs MCP Routing" guide in the partner-built Zoom plugin, part of Anthropic's knowledge-work-plugins repository on GitHub, treats the two approaches as complementary.

In the guide's words, "Zoom APIs are best for deterministic system integrations," while "Zoom MCP is best for AI-driven tool-based workflows." With MCP, an agent chooses tools according to context. The engineers can therefore sort their work by type: fixed system integrations go to the APIs, and assistant-driven work goes to MCP. If their project is an enterprise AI system that needs a stable automation core and an adaptive AI layer, the guide advises using both.